Someone who only wants reading material on speeding up a Claude API application can ask for exactly that and receive no code edits, test runs, plan, questions or closing offer. The answer takes one of two forms. One is a short list of fitting options, each a single line naming what it risks. The other is a set of links headed by the Reduce Latency page, with broken pages dropped. A request worded like this produces the second form:

```
/claude-api latency-optimize links are all I need
```